An engineering manager imagines a future in which two colleagues from her company already lead the Model Context Protocol (MCP) Governance Working Group and a third, equally active, wants to join them. She asks whether the project would allow one employer to hold that many seats.

It would not. The Governance Working Group's charter contains an org-diversity rule: no more than 2 Leads may come from any single organisation. A third Lead from her company would break that cap.

The rule operates at two points. It is enforced at selection time, when the group picks someone for an open Lead seat, so the third colleague could not be chosen while the other two are serving. It is also an invariant maintained throughout each term, which means that the limit keeps applying after the selection is over.